An administrator who inherits an old MCP tunnel deployment for Claude Enterprise may need to know what the research preview's Helm chart was called. For chart version 2, the answer is `mcp-tunnel`. That chart can be recognized by its images as well: it runs the proxy from `mcp-proxy` and includes no image for a tunnel client. Leave the chart of such an install unchanged, because under Argo CD or `helm template` nothing stops chart 3 from replacing it.